Linked billing in Claude Platform OAuth (beta) requires pushed authorization requests, or PAR, as defined in RFC 9126. With PAR, your back end first sends the authorization parameters to `auth.claude.com`, at `https://auth.claude.com/v1/oauth/par`. It gets back a `request_uri`, which then goes into the browser redirect. If that `request_uri` has expired or was already used, `auth.claude.com` displays an error page without redirecting, and you start again with a new pushed authorization request.